**My pipeline normalizes the expression matrix early on. I assume I need to set the raw counts aside first if I want to run scVI later. Is that correct?**

Yes. According to the scvi-tools skill in Anthropic's bio-research plugin, scvi-tools models require raw integer count data, and the skill treats this as a critical requirement. Its approach is to copy the counts into a layer of the AnnData object before normalization and then register that layer when setting up the model:

```python
adata.layers["counts"] = adata.X.copy()  # Before normalization
scvi.model.SCVI.setup_anndata(adata, layer="counts")
```

Order matters here. The copy has to be made while `adata.X` still holds raw counts, and `layer="counts"` then tells scVI where to find them.